# Risk Briefing: Computer Use, According to the Anthropic Computer Use Demo README

**Status.** The README of the Anthropic Computer Use Demo (repository anthropics/claude-quickstarts) labels computer use, in which Claude controls a desktop computer, a beta feature. It adds that the Beta API behind the reference implementation may change.

**Nature of the risk.** Computer use carries unique risks that differ from those of chat interfaces and standard API features. The README says they are heightened when computer use is applied to the internet.

**Prompt injection.** The README states, without tying the warning to a particular model version, that "In some circumstances, Claude will follow commands found in content even if it conflicts with the user's instructions." Instructions on webpages or inside images may override what the user asked for or cause mistakes. The suggested response is to isolate Claude from sensitive data and actions.

**Precautions the README suggests considering.**

| Precaution | Purpose or scope |
|---|---|
| A dedicated virtual machine or container with minimal privileges | Prevents direct system attacks or accidents |
| No model access to sensitive data, such as account login information | Prevents information theft |
| Internet access limited to an allowlist of domains | Reduces exposure to malicious content |
| Human confirmation | Covers decisions that may have meaningful real-world consequences, and any task requiring affirmative consent |

Accepting cookies, executing financial transactions and agreeing to terms of service are the README's examples of tasks that require affirmative consent.

**End users.** Developers who plan to enable computer use in their own products are asked to do two things first: inform end users of the relevant risks and obtain their consent.